A `condition` in an Anthropic federation rule can limit Claude API access through Workload Identity Federation to the nodes of a single Google Cloud project. This applies on Google Kubernetes Engine (GKE), to identity tokens requested with `format=full`. The federation rule is what decides whether a workload's Google-signed token gets exchanged for an access token. An expression for a project called `my-project` reads:

```text
claims.google.compute_engine.project_id == "my-project"
```